**Five mistaken beliefs about cutting the cost of a Claude app**

These beliefs come up in eval-driven cost-reduction searches, where a team uses its own eval to lower cost at equal or better quality.

**"A team of models beats one expensive model."** In every measured comparison on representative benchmark evals, one strong model at the right effort setting beat each team shape on the cost-score plane. Re-measure on the app's own eval, but expect the single model to win.

**"Cheap tokens lower the bill wherever they are placed."** They pay when the cheap model replaces the strong one on the work, which is substitution. Placing a cheap helper beside a strong lead model is addition, and it never pays, because consuming that help costs the lead roughly an order of magnitude in its own tokens.

**"An advisor model helps any executor."** The executor is the model doing the task. Advisors pay when it is genuinely weak, below the lead's tier, and only down to a floor. That case justifies a task-shape preflight, not automatic adoption.

**"Any lower bill is a win."** Each candidate change predicts a mechanism, the reason cost should fall. When cost falls through some other mechanism, the saving is an unexplained confound that will not survive production, and the change is rejected. When the mechanism appears but cost merely ties, the edit didn't bite, and it is rejected too.

**"The best scores from each round add up to the result."** Three sequential selections, each made on the data that chose it, inflate the combined win. The figure to report comes from the final joint confirm (Step 5 of the search order), judged against the quality band, cost margin and mechanism gates.